**Isn't the Claude content moderation cookbook's approach only meant for ads?**

No. Ad creatives are the worked example, but Anthropic's "Content policy enforcement with Claude" cookbook says its pattern isn't tied to any one kind of content. The pattern has three parts: compile the policy into rules, extract typed fields from each submission, and let a rule engine give the verdict. According to the cookbook, it fits anywhere content gets checked against a written policy. The cases it lists are product listings, ad creatives, comments and reviews, job postings, seller profiles, video and podcast metadata, and marketing copy going through legal or brand review.